**Q: Which event do I send to cancel a dynamic workflow run in Claude Managed Agents?**

No client event ends a run directly, and that includes `user.interrupt`. In Claude Managed Agents (beta) you stop workflow runs by asking the agent: send a `user.message` telling it to stop its runs, such as:

```text
Stop all of your workflow runs.
```

A run stopped this way ends with `result.type: "stopped"`. The message returns 400 while the session is `idle` with `budget_reached`, and also with `requires_action` (async tools usually excepted), so raise or remove the budget, or answer the waiting tool calls, before sending it.